**Is a host allowlist enough to secure a Managed Agents deployment?**

*I've restricted my environment to a few hosts. Can I skip the other controls now?*

No. The security limits in Claude Managed Agents (beta) do not replace each other. Limiting the environment's hosts, for example, does not stop the agent from using a credential on a host that you allowed.

Suppose your order service is an allowed host and the agent has a key for it. The host limit leaves the agent able to use that key there. To narrow what it can do, require approvals for risky actions and limit the key's permissions at the order service, because Managed Agents settings do not limit a key's permissions.